Before a real-estate listings company picks a language for its new description writer, the team wants to know what each candidate offers for showing Claude's text live. One engineer prefers an `async` Python web service, another prefers TypeScript, and the existing website runs on PHP.

All three have an Anthropic SDK that streams Messages API responses, meaning the reply is delivered incrementally rather than in one piece. The Python SDK and the TypeScript SDK each offer multiple ways of streaming. The Python SDK allows both sync and async streams, so it suits the async service as well as a plain blocking script. The PHP SDK provides streaming through `createStream()`, which lets the team keep the feature inside the existing website. The documentation in each SDK covers the details of its streaming options.